Diego inherited a Blazor sales dashboard whose report screen no longer works properly after a colleague changed how the app renders. He needs help repairing the existing DevExpress setup, and later he will have to add a screen for editing report layouts.

Both tasks belong to devexpress-reports-blazor, a skill in the Dx Reporting plugin on the Claude marketplace. The skill is for adding, configuring and fixing DevExpress report viewers and the Report Designer in Blazor apps, and it names three modes: Interactive Server, WebAssembly and Auto. The components it covers include `DxReportViewer`, `DxDocumentViewer` and `DxReportDesigner`. Repairing a viewer is in scope because the skill lists fixing along with adding and configuring, and his later editing screen corresponds to the Report Designer. Diego adds the plugin with the "Add to Claude" link on its listing.